**Q: Where does Claude Sonnet 5.6 fit? I can see why someone would pick the cheapest model or the strongest one, but when is Sonnet the right call?**

Claude Sonnet 5.6 is the suggested starting model when you need both speed and capability for well-scoped work in coding, agents, and enterprise workloads. Example uses are bug fixes, targeted code generation, data analysis, content creation, visual understanding, and agentic tool use.

"Well-scoped" is the useful test. Fixing a specific bug suits Claude Sonnet 5.6, while large-scale refactoring or a multihour autonomous coding agent points to Claude Opus 5.6. If the lowest latency and price matter most, Claude Haiku 5.5 is the suggestion.